Searching the Claude API Rust SDK for a `Beta`-prefixed parameter type to hand to `client.beta().messages().create(...)` leads to the wrong name. The prefix appears on most beta types in the `anthropic` crate (which is in beta), for instance `BetaFallbacksParam` and `BetaMessageParam`, yet the request parameters keep their plain name. What changes is the `use` line: a beta request takes `MessageCreateParams` from the beta module.

```rust
// for client.messages():
// use anthropic::types::messages::MessageCreateParams;

// for client.beta().messages():
use anthropic::types::beta::messages::MessageCreateParams;
```